**We deploy Claude Code's managed settings file through MDM, and a colleague set one policy in the admin console last week. Now most of the MDM rules seem to be ignored, with no error. I thought the two were merged?**

By default they aren't. Claude Code uses only the first managed source that delivers a policy key, and it checks the admin console first. Once the console sets even one policy key, Claude Code ignores the MDM copy and shows no warning about it. The exception is the keys that are read from every source.

So under the default behavior, your MDM file is the source Claude Code uses only when the admin console sets no policy key. That matters because MDM delivery to enrolled devices gives stronger enforcement than console delivery.